How long does a thread last in the Claude API, and what brings it to an end? Rules exist for both questions, as they do for replay and for the `thread` field itself. The same feature has a set of unsupported features, plus availability and data retention terms that are specific to it. These are all aspects of Message Threads.